A backend engineer at a logistics startup finds a set of ready-made instructions for her coding agent that is mostly right, though a few recommendations clash with how her team's code is organized. She wonders whether she is stuck with it as published. If it came from skills.sh, the registry where developers discover and install agent skills, she isn't. Every install from skills.sh gives the user a local copy, which she can edit to fit her codebase. Andrew Qu, the Vercel Chief of Software who built the registry, told Anthropic that this was the design from the start: "you download knowledge that's good by default, and over time it evolves to fit your needs better than the defaults would." He said he has watched people edit their copies this way.